On a kitchen smart display running Claude Fable 5.2, slow replies are the top complaint, and the team is debating whether to switch off internet lookups. One engineer asks what that would do to questions about children's fever medicine.

The display's system prompt holds Anthropic's medication dosing block, text in `<medical_guidance>` tags that has Claude give a child's over-the-counter dose from the product label rather than from memory. What Claude Fable 5.2 does under that block turns on whether it has web search, such as the web search tool:

- **Search available:** Claude checks the label before it answers. That check adds latency and search costs.
- **No search:** Claude doesn't give a dose. It sends the person to the label's dosing chart, a pharmacist, or the child's doctor.

Removing search therefore drops the label check along with its delay and cost, and parents get a referral in place of a number. The block's text stays as written in both setups.